A nonprofit's help desk volunteer, Olu, has two tickets. One coworker says the emailed sign-in link "never works," and another says a connected tool stopped appearing in Claude.

The Claude Compliance API's activity feed covers both. A magic link is a sign-in link sent by email, and it produces three activity types: `magic_link_login_initiated` when the user requests the email, `magic_link_login_succeeded` when the user signs in with it, and `magic_link_login_failed` when the attempt fails. Comparing them shows whether the link was requested and how the attempt ended.

For the second ticket, `integration_user_connected` and `integration_user_disconnected` record a user connecting to or disconnecting from an integration.

```http
GET /v1/compliance/activities?activity_types[]=magic_link_login_initiated&activity_types[]=magic_link_login_failed&activity_types[]=integration_user_disconnected
```